Amara, a market researcher whose company is on a Team plan, chats with Claude about survey results and then asks it to process her spreadsheet. Later she finds the conversation on a different model. When she tries to pick her original one again, she gets a message starting `Your organization's settings don't allow this model here`.

Her admin has set `availableModels`, the Claude Code allowlist of permitted models, in server-managed settings. On a Team plan, a conversation in the new unified Claude experience isn't checked against that list until it runs in a remote Cowork session, for example to run code or work with files. A conversation that moves there on an unlisted model normally switches to a listed model with no notice.

In that remote session a pick outside the list fails, normally with the message she saw. Amara should choose a listed model or ask her admin to add hers.